# Retrospective: an edit to `Workflow` that invited forty subtasks

This hypothetical retrospective concerns a team adapting Anthropic's Python orchestration mode example for the Claude API (model `claude-opus-5-6`). Orchestration mode is an application-built switch, flipped by mid-conversation system messages on the models and platforms that support them.

**What changed.** The original `Workflow` tool `description` has a purpose statement and four labeled parts: Opt-in, Quality patterns, Granularity and Standing consent. The team deleted Granularity and wrote "create one subtask per block of ten lines" in its place. For a 400-line module, that asks for forty subagents.

**Why the schema offered no protection.** The `input_schema` contains a single required property:

```python
"subtasks": {
    "type": "array",
    "items": {"type": "string"},
    "description": "Independent subtask prompts to run as parallel agents",
}
```

Forty strings satisfy it as well as eight do. The sizing advice lives in the description text.

**Why it would recur.** With the mode on, Standing consent makes authoring and running a workflow the default for every substantive task, leaning toward adversarial verification of findings. Only conversational turns and trivial mechanical edits are left for solo work. A poor splitting rule therefore applies to most real requests, and fan-out multiplies token usage.

**Corrections.**

1. Restore the original scoping rule: one distinct concern, component or question per subtask, rather than one per line or per file section.
2. Restore the scale guidance. A focused review of a module of a few hundred lines rarely needs more than about ten subtasks, while a broad audit of a large codebase can justify more.
3. Keep the hybrid that Quality patterns names as "a useful default", in which inline scouting discovers the work-list first and the fan-out follows that list.